**Retargeting an eval hill-climb**

Retargeting points the `/claude-api hillclimb` loop at a new metric once the original goal for a Claude-powered app has plateaued, meaning it no longer moves outside noise. The new target is the untried guardrail metric or performance field with the most headroom. Another round runs with the analyzer, the subagent that reads failures, aimed at that target, under the constraint of not regressing what has been won. The user is asked first, since they set the goal and may consider the work done.